**Q: One of our four candidates loses no matter how I adjust the weights. My instinct is to keep it in the memo as a backup. Isn't that the safer move?**

The trade-study-report skill in the Claude for Manufacturing plugin takes the opposite view. An option that loses across the entire plausible range of weightings, meaning every set of criterion weights a reasonable reviewer would consider, is not a close alternative and is "not actually in contention." The skill tells Claude to say so in the trade-study memo. The memo can then recommend dropping that option from further consideration rather than carrying it forward as a hedge.